When a non-disclosure agreement ends, or when one side asks, the receiving party is normally expected to return or destroy the confidential information and every copy of it. A workable clause also lets that party keep copies that law, regulation, or internal compliance and backup policies require, and it asks for no more proof than a certification of destruction, since a sworn affidavit counts as onerous. These four checks, covering trigger, scope, retention exception and certification, form the "Return and Destruction" criterion in triage-nda, a skill in Anthropic's legal plugin (knowledge-work-plugins repository).